**Three destinations for model calls**

The inference provider, meaning the place that receives model calls, is selectable on self-hosted Claude Managed Agents. The server can send those calls to the Claude API, to a cloud provider, or to a model gateway that you run. This choice is optional and isn't offered by the hosted service. Note that features such as web tools and fast mode depend on the provider you pick.